The customer-escalation skill in Anthropic's customer-support plugin advises putting a deadline on each escalation and communicating that deadline. It explains the advice in one line: "urgency without a deadline is ambiguous." The skill, which packages support issues for engineering, product or leadership, lists this as the fourth of its seven escalation best practices.